**Deciding which sites an agent may reach**

Oskar administers infrastructure for a furniture retailer and is reviewing three planned Claude assistants. One renames local files, one checks prices on two known supplier sites, and one researches competitors wherever the search leads. He wants each to get only the internet reach that it needs.

For managed agents on Claude Platform (agent loops that Anthropic hosts), this is set in the environment's networking config. With `limited` networking, the sandbox and the web tools reach only the hosts listed in `allowed_hosts`.

The file renamer needs no network, so its environment lists no hosts, as in this Python SDK call:

```python
import anthropic

client = anthropic.Anthropic()

environment = client.beta.environments.create(
    name="renamer-env",
    config={"type": "cloud", "networking": {"type": "limited"}},
)
```

The price checker also uses `limited`, with both supplier hosts in `allowed_hosts`. Only the researcher gets `unrestricted`, which is meant for agents that must reach sites that can't be listed in advance.